A tutoring platform charges each school's Claude usage to the school's own Claude organization. One morning, requests for one district are all refused, while the platform's database still shows the district as connected. No notice ever arrived.

This is possible under Linked billing, in beta on the Claude API, because Anthropic doesn't tell the developer when a customer unlinks. An ended connection is one of the usual causes of refused requests. A connection, the tie between a customer's Claude organization and its user profile, typically ends in one of three ways: the customer unlinks the app, an Admin of the developer's organization unlinks the customer in the Claude Console, or the developer's back end ends it through the API. Less common ways exist too. The platform therefore has to check whether customers are still linked and not trust its stored flag.